# Decision guide: should a Claude Code subagent load CLAUDE.md?

CLAUDE.md files hold the instructions Claude Code loads for you and your project. Whether a subagent sees them depends on its type and on one setting.

**Keep the default when the subagent should follow your project's conventions.** A non-fork subagent normally receives the same hierarchy as the main conversation. That covers `~/.claude/CLAUDE.md`, project rules, `CLAUDE.local.md`, managed policy files, and any `AGENTS.md` files loaded as project instructions.

**Expect none of it at startup from three built-ins.** Explore, Plan, and `web-fetch` skip the hierarchy.

**Opt out for one of your own subagents when it doesn't need those files.** Add this to its frontmatter, or set the same field in `--agents` JSON:

```yaml
omitClaudeMd: true
```

The user, project, and local files are then left out. Managed policy files still load, unless the subagent's definition itself comes from managed settings, in which case it loads no CLAUDE.md files at all.

**Remember the subdirectory exception.** Skipping applies to startup. When Explore, Plan, or an `omitClaudeMd` subagent works with files in a subdirectory, that directory's `CLAUDE.md` and any matching path-scoped rules still load.

**Decide which rules must travel.** Most need not. The main conversation keeps your CLAUDE.md while it reads what these subagents return. A rule that has to govern the subagent's own work belongs in your delegation prompt:

```text
Use the Explore subagent to find where sessions are created. Ignore the vendor/ directory.
```